`remaining`, the optional field of `task_budget` in the Claude API's beta task budgets feature, carries a budget remainder over from a prior request. Decrementing it while also resending the full conversation history gives the model an under-reported budget. The countdown then drops faster than it should, and a supported model such as claude-opus-5-6 finishes earlier than the budget allows. The recommended approach is to set a generous budget and let Claude self-regulate, without mirroring the countdown client-side.